The Events tab is one of five tabs in the Inspector, the side panel of the Claude Console's session viewer for Claude Managed Agents (beta). It lists every raw event on the current thread, ordered as the server sent them. Selecting an event displays its JSON. A message gets an additional Deltas view, showing its event deltas, if it streamed while the page was open.